**I keep begging Claude in the prompt to match my schema. Does the Claude API have a real setting for that?**

It does. The feature is called structured outputs, and you configure it with `output_config.format`. Structured outputs enforces a schema, which is the thing you've been trying to get through prompt wording. The feature also involves grammar compilation and caching, so expect both terms when you read about how it works. The Structured Outputs page in the Claude Platform docs shows how to use `output_config.format` and explains schema enforcement, grammar compilation and caching. Take the exact shape of the setting from that page when you write your request.